**Q: I'm new to Jupyter. I ran `uv sync` for the Claude Agent SDK cookbook, but how do I make the notebooks use that virtual environment?**

Register the virtual environment as a Jupyter kernel, which is the Python process that runs a notebook's code. The setup instructions for the Claude Agent SDK recipes in Anthropic's claude-cookbooks repository give this command, as the step after cloning the project and running `uv sync` in `claude-cookbooks/claude_agent_sdk`:

```bash
uv run python -m ipykernel install --user --name="cc-sdk-tutorial" --display-name "Python (cc-sdk-tutorial)"
```

The kernel's name is `cc-sdk-tutorial` and its display name is "Python (cc-sdk-tutorial)". Every notebook in the directory runs on this one kernel.